**Adding references and connections cheaply**

Viktor, a site reliability engineer, hesitates to give Claude Code his long incident playbook or to hook up Slack, fearing that each will crowd the context window from the first message. For now he pastes excerpts as needed.

Both additions load in stages. A skill is a markdown file of knowledge or workflows. By default, Claude Code loads only skill descriptions at session start, a low cost present on every request, and brings in the full content when the skill is used. His playbook's body stays out until he invokes it or Claude finds it relevant.

An MCP server connects Claude to an external service such as Slack. At session start Claude Code loads the tool names, and full schemas arrive on demand. The context cost stays low until a tool is used.